An HR partner supports engineers who must rate themselves in a large spreadsheet where some rows do not apply to their role. People keep asking her which parts they should fill in.

Jamf's engineering team faced that problem. Its performance review spreadsheet covers seven areas across levels from Associate to Principal, and depending on the role, some competencies do not apply. Software engineer Nick Benyo told Anthropic that engineers had to navigate it on their own, with limited guidance on what a good answer looks like, and many found it intimidating.

The team built a skill, a reusable guided workflow, in Claude Cowork that turns the spreadsheet into a guided conversation. It begins by asking for the engineer's name, level and role type. From those answers it builds a personalized checklist of the competencies to cover.